Two minutes instead of the ninety a supervisor typically spends putting the morning report together by hand: that is the cost claimed for simply asking for it. A supervisor says "morning report" and gets the same artifact that an automated trigger would yield. The figures come from the Claude for Manufacturing scheduling document, which treats this human trigger as a legitimate answer and expects most plants using the Anthropic plugin to begin there.